The demand-intake skill of Anthropic's claude-for-legal litigation-legal plugin always asks eight core questions before a demand letter is drafted. In order, they cover demand type, parties, triggering event, legal/contractual basis, desired outcome, deadlines, prior outreach and distribution. The first question takes one of these values:

```
payment | breach-cure | cease-desist | employment-separation | preservation | other
```